Given a pair of coordinates, Samira expected a single web request to return tomorrow's temperature for her drone-survey sites. The reply held a link instead, and her Kotlin code found no forecast in it.

The `HttpClient.getForecast(latitude, longitude)` helper in the Model Context Protocol (MCP) Kotlin weather server tutorial handles this with two requests to the National Weather Service API, which covers US locations only. First it gets `/points/$latitude,$longitude` and reads the forecast URL from `properties.forecast`, failing with "No forecast URL available" when that is null. Then it gets that URL and reads the forecast `periods`.

```kotlin
suspend fun HttpClient.getForecast(latitude: Double, longitude: Double): List<String> {
    val points = this.get("/points/$latitude,$longitude").body<PointsResponse>()
    val forecastUrl = points.properties.forecast ?: error("No forecast URL available")
    val forecast = this.get(forecastUrl).body<ForecastResponse>()
    return forecast.properties.periods.map { period ->
        """
            ${period.name}:
            Temperature: ${period.temperature}°${period.temperatureUnit}
            Wind: ${period.windSpeed} ${period.windDirection}
            ${period.shortForecast}
        """.trimIndent()
    }
}
```

`PointsResponse` and `ForecastResponse` are `@Serializable` data classes for the two replies, and the client's default URL is `https://api.weather.gov`.